The daily mode of the `/brief` skill in Anthropic's legal plugin, run as `/brief daily`, gives a legal team member a morning summary of legal-relevant items. For this mode the skill tells Claude to learn the user's preferences over time. Two kinds of preference are named: what the user finds useful and what the user wants filtered out.